Hana, a data analyst, inherited a `utils.py` file with no tests. Her routine so far has been to ask an assistant for tests, run them by hand, paste back the failures, and repeat.

A Claude Agent SDK agent with the `Bash` tool enabled can take on that whole cycle, because `Bash` lets it run terminal commands. One prompt covers writing, running and repairing. This Python script shows the setup:

```python
import asyncio
from claude_agent_sdk import query, ClaudeAgentOptions, ResultMessage


async def main():
    async for message in query(
        prompt="Write unit tests for utils.py, run them, and fix any failures",
        options=ClaudeAgentOptions(
            allowed_tools=["Read", "Glob", "Bash"], permission_mode="acceptEdits"
        ),
    ):
        if isinstance(message, ResultMessage):
            print(f"Done: {message.subtype}")


asyncio.run(main())
```

The loop continues while Claude calls tools, observes results and picks its next step. It ends when Claude finishes the task or hits an error.